**Troubleshooting: tax IDs and invoice names on a Claude Team plan**

*No Tax or VAT ID field shows up during signup.* On the Team plan signup form, this field appears only after address information has been entered, so fill in the address first. If the field is still absent, the condition to keep in mind is eligibility: it is displayed only when the address is eligible for tax purposes. The field is optional.

*You entered an ID and want to move on with signup.* When a Tax or VAT (value-added tax) ID is supplied, signup can proceed once it has been entered correctly. Compare what you typed with your organization's actual ID.

*Invoices should carry the company's name, not the name tied to the payment method.* A business on a Team plan can set a different name. The person to do this is an organization Owner, who goes to Organization settings > Billing and, while adding or updating the payment method, checks the box labeled "Use a different name on invoices".

*The box is checked and the name still has to be supplied.* Checking the box is the first of two actions. The Owner then enters the company name in the "Bill to" field so that the invoice reflects it correctly.

*An older invoice still shows the previous billing details.* This is expected. Updated billing details on a Team plan apply to future billing cycles, and invoices that were completed earlier cannot be changed retroactively.